`first_id` appears at the top level of the Claude API's List Workspace Members response and contains the first ID in the `data` list, which is the array of members on the page. It is either a string or null. To retrieve the previous page, send it as the `before_id` query parameter:

```
GET /v1/organizations/workspaces/{workspace_id}/members?before_id={first_id}
```